# Reference card: the `/artifacts` command in Claude Code

**Purpose.** The `/artifacts` command lists artifacts, the interactive pages that Claude Code publishes to claude.ai. Artifacts are available on Pro, Max, Ultra, Team, and Enterprise plans.

**Contents of the list.** Both the artifacts you own and those that others shared with you appear. Artifacts from the current session are at the top, under the heading **This session**.

**Where the data comes from.** Claude Code reads the list from your claude.ai account. For that reason the command works in a brand-new session and after `/clear`, when a link has scrolled out of the terminal.

**Keys, after selecting an artifact:**

| Key | Action |
| :- | :- |
| `Enter` | Attaches the artifact if it isn't attached to the current session, and opens it in the browser if it is |
| `o` | Opens it in the browser |
| `c` | Copies its link |
| `d` | Outside a cloud session, permanently deletes an artifact you own once you confirm |

**Choosing between `Enter` and `o`.** The result of `Enter` depends on whether the artifact is attached. To look at a page from an older session in the browser, press `o`.

**Warning on `d`.** Deletion is permanent, and the link stops working for everyone, you included.

**Browser counterpart.** The gallery at claude.ai/code/artifacts lists the artifacts you've created.